A cost accountant sees a scrap figure on the morning Operations page and wants to trace where it came from. Another figure shows words where he expected a number.

The morning-plant-pulse skill in Anthropic's Claude for Manufacturing plugin keeps its numbers in `figures.csv`, written by the engine `pulse_compute.py`. The file has one row per number, with these columns:

```
id, figure, value, unit, period, source, filter
```

He finds the scrap row and reads its `source`, `period` and `filter`. The words he saw are deliberate: a value that could not be computed reads `not computable`, never 0. This file is the page's figures block, and the prose and every table quote it. The skill treats a number on the page that has no row in `figures.csv` as a defect.